Staff at Bartholomew's consulting firm were used to a "Session cost (estimate)" line above the message box. After he rolled out a program that prints the department's monthly budget, colleagues on updated machines reported that the cost figure was gone.

This is expected in Claude Desktop on third-party (3P). The budget text is the status line, set with the `sessionStatusLine` key. On Claude Desktop 4.16336.0 or later, when `inferenceModelPricingEnabled` is also on, the status line replaces the "Session cost (estimate)" line. Bartholomew can bring the figure back through his own program: while that pricing key is on and the session has an estimate, Claude Desktop sends the program the same sum as `cost.total_cost_usd` in its JSON input. The value is for display only and can differ from the provider's bill.